**Q: I assumed the Zoho Projects plugin for Claude only handles tasks. Is that right?**

No, tasks are just one of five kinds of Zoho Projects objects that it covers. The Zoho Projects plugin in the Claude marketplace provides 24 MCP tools, meaning named operations that Claude can call, and they divide as follows:

- Portals: 2 tools
- Projects: 6 tools
- Task lists: 6 tools
- Tasks: 5 tools
- Phases: 5 tools

Only five of the 24 tools deal with tasks themselves, such as createTask and getTaskDetails. The other 19 work on portals, projects, task lists and phases, with names like getAllPortals, trashProject, createTaskList and updatePhase.